The `datahub-lineage` skill, included in the DataHub Skills plugin on the Claude marketplace, is for questions about lineage in DataHub. Its description says to use it when the user wants to explore lineage, trace data dependencies, perform impact analysis, find root causes, map data pipelines, or understand how data flows between systems.